Halfway through a package swap at a law office, Elena's PowerShell window shows `0x80070005` ("Access is denied"). The standard package is already removed, and a partner leaning over her shoulder suggests rebooting.

A restart is exactly what to avoid. When provisioning the Claude Desktop on third-party (3P) offline package on Windows fails this way, or when Anthropic's Intune script `Install-Claude.ps1` prints "ERROR: Access is denied." and exits with code 1, Elena has each signed-in user select **☰ > File > Exit**. Then she reruns the script or the command right away:

```powershell
Add-AppxProvisionedPackage -Online -PackagePath <path to offline .msix> -SkipLicense
```

Should it fail a second time, or fail with a different error, she doesn't restart the device and doesn't have users sign out. She contacts the firm's Anthropic representative.